**I came across a file called absent-is-not-zero.md in Anthropic's plugins repo. What is it for?**

That file is `shared/absent-is-not-zero.md`, titled "Absent is not zero, and stale is not current." It belongs to the Claude for Manufacturing plugin in the `anthropics/claude-plugins-official` repository on GitHub, and it is shared across the plugin, so its guidance is not tied to any one skill. Its subject is what it calls "the single most common way a manufacturing skill produces a confident wrong answer", which is mistaking missing or outdated data for a fact about the plant. The plugin itself is a reference implementation. Its README says it is not actively maintained or monitored, does not accept contributions, and is provided as is, without warranty.